A support-tooling engineer at a logistics company wants to replay everything an agent did during one long customer case. She opens a single trace in her observability backend, finds only part of the work, and starts stitching traces together by timestamp.

Her agent runs in Claude Managed Agents, and the OpenTelemetry spans from the Claude API and the Anthropic SDK give her a better join key. In a Managed Agents session, spans carry two session attributes: `anthropic.session.id` and `gen_ai.conversation.id`. One session's spans can land in more than one trace, which explains why a single trace looked incomplete. To build a transcript or any other whole-session view, she should collect spans across traces and group them by these IDs. The first identifies the session, and the second identifies the session thread that a span belongs to.